**Which permissions to consent to**

Stefan looks after Microsoft Entra for a group with two subsidiaries. One reaches Claude through a gateway that takes ID tokens, and the other uses Foundry. Both want staff to connect from Word and Outlook with their Office work accounts.

Microsoft sign-in for the Claude for Microsoft 365 add-in uses the Entra app on the Enterprise Admin Console's Connection page, and it requires admin consent for that app's permissions. What Stefan grants depends on the provider:

- **Gateway that takes an ID token**: the Microsoft Graph delegated permissions `openid`, `profile`, `email`, and `User.Read`.
- **Foundry**: the Azure Cognitive Services delegated permission `user_impersonation`. Members also need the Cognitive Services User role on the resource.

For the gateway, an access token is the better choice if it's possible, because an ID token lasts about an hour and Office can keep returning it after it expires.